Picking clinical trial sites involves several kinds of work. Setting site criteria and checking lists against recruitment goals falls to the Clinical Feasibility Lead or Strategist. Compiling preliminary site and investigator lists and ranked selection packs is the job of the Site Selection Manager or Specialist. Local validation of proposed sites belongs to the Country Manager, and the final approval decision rests with the Study Manager. These four roles are the intended users of the Medidata connector in Claude.